The GitHub MCP server does not work with GitHub Enterprise Server (GHES), the self-hosted GitHub that Claude Code supports on Team and Enterprise plans. The workaround, for a session running on your own machine, is the `gh` CLI configured for the GHES host. Authenticate first, substituting your hostname:

```bash
gh auth login --hostname github.example.com
```

After that login, Claude can use `gh` commands in the session on that machine.